The coverage-first review prompt for Claude Opus 4.8 asks the model to surface everything it finds and to label each finding with confidence and severity, leaving the filtering to a later step. It is recommended for code-review harnesses where recall matters:

```text
Report every issue you find, including ones you are uncertain about or consider low-severity. Do not filter for importance or confidence at this stage - a separate verification step will do that. Your goal here is coverage: it is better to surface a finding that later gets filtered out than to silently drop a real bug. For each finding, include your confidence level and an estimated severity so a downstream filter can rank them.
```